**Follow-ups from a chat or a scheduled run**

A user who is chatting with Claude in Claude Desktop on third-party (3P) and wants something checked later needs version 20.24353.0 or later. The same version lets Claude arrange a later follow-up from inside the run of a scheduled task, which is a prompt saved with a schedule. Releases from 20.12914.0 up to that version support this in tasks in the Claude tab. In all three places, Claude does it by setting a reminder.